`apiKey` is the option of the `AnthropicFoundry` constructor that carries the API key in `@anthropic-ai/foundry-sdk`, the TypeScript SDK for reaching Claude via Microsoft Azure AI Foundry. Its default value is the environment variable `ANTHROPIC_FOUNDRY_API_KEY`, read as `process.env.ANTHROPIC_FOUNDRY_API_KEY`. The code below passes that same value explicitly.

```ts
const client = new AnthropicFoundry({
  apiKey: process.env.ANTHROPIC_FOUNDRY_API_KEY, // same as the default
  resource: 'example-resource',
});
```